# Design note: bounding advisor usage in a coding agent

**Context.** A coding agent on the Claude Messages API runs `claude-sonnet-5` as its executor and consults `claude-opus-5-6` through the advisor tool (beta header `advisor-tool-2026-03-01`). Two optional integers on the tool definition bound the advisor's work. Neither exists in Managed Agents.

```json
{
  "type": "advisor_20260301",
  "name": "advisor",
  "model": "claude-opus-5-6",
  "max_uses": 3,
  "max_tokens": 2048
}
```

**Number of calls.** Without `max_uses`, a turn can consult the advisor any number of times. At 3, a fourth attempt yields an `advisor_tool_result_error` whose `error_code` is `"max_uses_exceeded"`, and the executor carries on with no new advice.

**Scope of the count.** The agent sends many requests per task. Those that follow a `pause_turn`, and those whose final message consists only of `tool_result` blocks, extend the current turn and share its three calls. One exception matters if the agent adopts Resumable Messages (beta): for a turn resumed by resumption token, the limit applies per request, and the turn may total more than three calls.

**Size of each call.** The tool's `max_tokens` covers the advisor's thinking and its text combined, for each call. The smallest allowed value is 1024, and the default is the advisor model's output cap.

**Monitoring.** Setting `max_tokens` also makes the result report a `stop_reason`, in both the plaintext `advisor_result` and the encrypted `advisor_redacted_result` forms. Without the parameter the field is absent. It normally reads `"end_turn"`, and reads `"max_tokens"` when the advisor ran into the cap. Counting the latter shows whether 2048 is too tight, even though the advice from `claude-opus-5-6` is encrypted.